# Decision guide: which `claude plugin eval` option fits the situation

`claude plugin eval` in Claude Code usually runs each case with and without the plugin and reports the difference as `Δ`. The situations below call for a change from the defaults.

**Another tool owns `evals/`, and the whole team needs a new location.** Add `"experimental": { "evals": "quality/evals" }` to `plugin.json`. If the value is unusable, the run prints a `Warning:` line and falls back to `evals/`.

**You need a different location for one run.** Give `--eval-dir quality/evals` to `claude plugin eval` and to `claude plugin eval init`. It overrides the manifest entry, and cases, results, and `init` output all go to that directory. Use a relative path of plain names like `qa`; an absolute path or one with `..` is an error here.

**A case continues a recorded conversation, and you want its `Δ`.** With a path target such as `.`, rather than an installed plugin's name, a `context.history_file` case runs only with the plugin, on the assumption that the transcript already reflects it. A `single-arm (no Δ)` notice on stderr lists these cases. Pass `--ablation with-without` for the comparison.

**A case lacks `Δ`, has no history file, and you didn't pass `--ablation none`.** Check whether Claude Code found the plugin. For a path target, a case whose plugin couldn't be located defaults to one arm and gets no `W/OUT` score.

**The `tool_used: Skill` grader passes but `Δ` is negative.** Look at the judge before the plugin, since a small judge model can reject a correct answer over formatting that differs from the rubric. Re-run with `--judge-model sonnet` and tighten the rubric.